A developer at a travel agency wants an assistant that opens supplier sites, fills in booking forms and reads back confirmation details. All of the work happens on web pages, and his hand-written scraping code needs repair whenever a supplier redesigns a form.

Claude Opus 4.8 supports the browser use tool, which is meant for tasks inside webpages. Its identifier is `browser_toolset_20260801`, and that is the name to look for when he wires the assistant up.

The similar name `computer_toolset_20260801` refers to something else: the computer use toolset, which Claude Opus 4.8 also supports, along with the `computer_20251124` tool version. Since the agency's job stays within supplier websites, the browser use tool matches the description of the task.